**Q: My remote desktop backend can't do drags or middle clicks. Do I have to stub out every action for the computer toolset? What's the full list, anyway?**

You don't need stubs. In the Anthropic Python SDK, a subclass of `BetaAbstractComputerToolset20260801` (the beta `computer_toolset_20260801`) overrides only the tools its backend supports. A tool that you don't override is sent to the API as `enabled: false`.

The tools you can override are `key`, `hold_key`, `type`, `cursor_position`, `mouse_move`, `left_mouse_down`, `left_mouse_up`, `left_click`, `left_click_drag`, `right_click`, `middle_click`, `double_click`, `triple_click`, `scroll`, `wait`, `screenshot` and `zoom`. Leave out `left_click_drag` and `middle_click`, and both go out disabled. One exception applies: overriding the `execute` hook marks every tool as served, so in that case turn off the unsupported ones through the `configs` option.